A student filling in the chat routes assumes he needs a separate API method for typing to the agent, for defining an outcome, and for approving a tool call. In Anthropic's Deal Desk workshop on Claude Managed Agents, one method handles all three: `sessions.events.send`. What changes is the event type. A chat message goes as `user.message`, and defining an outcome goes as `user.define_outcome`; both belong to exercise 3, in `app/api/steer/[id]/route.ts`. Confirming a gated tool call, one that waits on the user's confirmation, goes as `user.tool_confirmation`, which is exercise 6 in `app/api/confirm/[id]/route.ts`. He therefore calls the same method from both route handlers with the matching event type.